**My tutoring app's students often say "go back to the equation you wrote a minute ago." If I summarize the chat to save room, won't that wording be gone?**

Use keep-tail compaction on Claude Platform. It is a variant of on-demand compaction, in which your code asks the Claude API to condense a conversation into a summary. In the keep-tail form, only the older turns become the summary. The last few turns follow it word for word, so an equation from one of those recent turns reaches Claude exactly as written. Anything older than the kept turns is represented by the summary instead.

The feature is in beta, and requests need the beta header `compact-2026-09-04`.